**Q: I thought I had to delete my CLAUDE.md before Claude Code would use our AGENTS.md. Do I have to choose one?**

No deletion is needed. By default Claude Code does read a `CLAUDE.md` found on the project path instead of `AGENTS.md`, but you can route one through the other. Add a `CLAUDE.md` next to your `AGENTS.md` and have it import that file. Imports use the `@path` form, and an imported file loads along with the CLAUDE.md that pulls it in.

This approach covers two situations. It lets you keep a `CLAUDE.md` that you found and still want, and it also serves as the workaround when your session is one that can't load `AGENTS.md` directly.